# Design note: Claude Tag where two organizations meet in Slack

Claude Tag runs on the settings and plan of a Claude organization. Slack lets people from separate organizations meet in one channel, and Claude handles three such arrangements differently.

**Two companies in a Slack Connect channel.** A Slack Connect channel is one your workspace shares with another company. If both companies use Claude, control stays separate: each company's settings decide only whether its own Claude answers. Your Claude also doesn't reply to messages from the other company's Claude.

**Two Claude organizations sharing a channel inside one Enterprise Grid.** Here the channel is shared across workspaces that belong to different Claude organizations, each with its own settings and plan. Claude won't reply, and it posts a refusal message instead. An admin can't change this for a single channel, since no per-channel override exists. The same is true of the rules for a shared channel whose workspaces all belong to one Claude organization.

**A second organization elsewhere in the Grid.** Consider a channel shared between a workspace paired to your Claude organization and an unpaired workspace, one that isn't paired to any Claude organization. Once another Claude organization is paired to some workspace in the Grid, Claude narrows whose requests it acts on in that channel. It doesn't act for people outside your paired workspaces, or for people whose home workspace is paired to the other organization. The home workspace is the one Slack lists as the workspace on a person's account. Senders who are turned away can get a notice visible only to them. Members of your paired workspaces can get a refusal as well, so direct them to a channel that belongs to a single workspace.